**I emailed a plugin author that their "security concern" was `scan_did_not_finish`**

*Embarrassing. My notifier forwards `content_scan.reason` from the Claude Plugins API as the issue found. What did I get wrong?*

The `reason` field means different things depending on `status`. When a scan is `completed` with `fail`, it gives the main concern. When `status` is `errored`, the `content_scan` object has no `assessment`, and `reason` explains why the scan errored. It is not a concern that the scan found.

Branch on `status` before touching `reason`. For `errored`, send the value to your error handling (`scan_invalid_archive`, `scan_did_not_finish`, `scan_unavailable` or `null`) instead of reporting it as a finding. Requests that send the `ce-plugins-2026-09-01` beta get those strings with hyphens in place of underscores.